Every lookup that Lena's new script makes fails with "not found", even for an integration she knows three current coworkers asked for last week. She has checked the URL spelling twice and started to suspect the route was never released.

The first thing to check is the beta header. Each request to the Get Connector Request endpoint, `GET /v1/organizations/connector_requests/{directory_connector_id}`, must include `anthropic-beta: ce-connectors-2026-09-16`. Without it, the Claude API answers `404`, exactly as if the endpoint did not exist, so nothing in the status points to the missing header.

```bash
curl https://api.anthropic.com/v1/organizations/connector_requests/$DIRECTORY_CONNECTOR_ID \
    -H 'anthropic-version: 2026-10-21' \
    -H 'anthropic-beta: ce-connectors-2026-09-16' \
    -H "Authorization: Bearer $ANTHROPIC_API_KEY"
```

This endpoint is part of the Connectors API, which is in beta and available to Claude Enterprise organizations only. A `404` also appears when no current member has asked for the connector.